Grafana (self-hosted), the plugin that connects Claude Code to a live Grafana instance, is not limited to the kind of deployment in its name. Its Claude marketplace listing states that it works with both self-hosted Grafana and Grafana Cloud instances. In either case it requires Docker and a Grafana service account token.